Analyzing telemetry, finding the root cause of an issue and suggesting a code fix were the three tasks that Sentry gave to Claude when it first released its AI debugging agent. That agent is called Seer. The telemetry it worked from was the per-error context gathered by Sentry's software monitoring platform, including logs, metrics, spans, trace connections and stack traces.